**FTC requirements in Anthropic's Enterprise AI Transformation Guide for Retail**

FTC requirements are the advertising and marketing standards that Anthropic's Enterprise AI Transformation Guide for Retail cites for AI-generated marketing. According to the guide, AI-generated marketing claims must be accurate, endorsements must be disclosed, and sponsored content must be transparent. It recommends two steps: include human review of AI-generated marketing content before publication, and develop clear brand guidelines for AI to prevent inaccurate product claims or synthetic reviews.